Governance, the third of the five Claude Enterprise rollout decisions, settles who can build customizations, who can share them, and how freely they may do so. The right answer depends on what access already reaches, meaning the surfaces (places members use Claude) and connectors each group has been given. For that reason Governance is decided after Structure & Identity and Access, and before Spend and Visibility.